**`claude --version`**

`claude --version` confirms that Claude Code is installed. On a working installation it prints a version number followed by `(Claude Code)`.

```bash
claude --version
```

After a native install, wait for the installer to finish, then open a new terminal window and run the check there. The native install command displays no progress during the download of Claude Code, so a quiet terminal at that stage is expected.